`TypeError` in the TypeScript SDK v1 and `ValueError` in the Python SDK v2 signal the same mistake: more than one credential given to a Claude API client. The check covers `new Anthropic()` and a single `withOptions()` call in TypeScript. In Python it covers the `Anthropic` constructor and a single `copy()` or `with_options()` call. Empty values are ignored in the count, meaning `null` and `undefined` in TypeScript and `None` in Python.

```typescript
new Anthropic({ apiKey, authToken });       // throws a TypeError
new Anthropic({ apiKey: null, authToken }); // one credential
```